`CLAUDE_CODE_ENABLE_DEPRECATED_ADVISOR` keeps Claude Code's deprecated advisor tool usable after the tool turns off. Give it the value `1` in your shell, in user settings, or in managed settings; Claude Code ignores it in project and local settings. The variable requires Claude Code v2.1.353 or later.

```bash
export CLAUDE_CODE_ENABLE_DEPRECATED_ADVISOR=1
claude
```